The manifest reference of the plugin-structure skill (plugin-dev plugin, anthropics/claude-plugins-official) recommends five metadata practices for `plugin.json`, the manifest of a Claude Code plugin. A version should always be included, so that changes and updates can be tracked. Descriptions should be clear enough for users to understand the plugin's purpose. Contact information enables user support, and a link to documentation reduces the support burden. The license chosen should match the project's goals.